**Having the customer review drafted before anyone asks for it**

The customer document should exist before the first customer success manager requests it. Claude Cowork can look every weekday at 9am for `#inc-` channels marked resolved in the last 24 hours, run your saved `/incident-review` skill on each, and write the draft to `Support/Incidents/<incident-id>/customer-review.md`. The feature behind this is a scheduled task, set up either by asking Claude or through Scheduled in the sidebar. Reaching a local folder requires the computer to be on and awake and the Claude desktop app to be open.